The build-dashboard skill in Anthropic's Data Analyst plugin produces a single self-contained HTML file, and its data size guidelines say how much data that file can carry. A dataset under 1,000 rows can be embedded directly in the HTML with full interactivity. A dataset of 1,000 to 10,000 rows can also be embedded in the HTML, with the caveat that it may need pre-aggregation for charts, meaning the rows are summarized before being embedded.